Switching the local camera on or off in the Zoom Video SDK for Windows takes one call in each direction: `startVideo()` to enable it and `stopVideo()` to disable it, each reporting a `ZoomVideoSDKErrors` result. These calls act on the local user's camera only. Remote users' video is outside what this helper controls, a point the Zoom plugin's Windows API reference calls out as a warning. The interface that holds the two methods is `IZoomVideoSDKVideoHelper`, which `getVideoHelper()` on the `IZoomVideoSDK` object returns.

```
startVideo() → ZoomVideoSDKErrors
stopVideo()  → ZoomVideoSDKErrors
```